**Combining `listSessions()` and `getSessionMessages()`**

`listSessions()` and `getSessionMessages()` work together in the TypeScript Agent SDK to read the newest session of a project. The first call uses `limit: 1`, which yields the latest session because results are sorted newest first. The code then checks that `latest` exists. Finally, `latest.sessionId` goes to `getSessionMessages()` with the same `dir` and a cap of 20 messages.

```typescript
import { listSessions, getSessionMessages } from "@anthropic-ai/claude-agent-sdk";

const [latest] = await listSessions({ dir: "/path/to/project", limit: 1 });

if (latest) {
  const messages = await getSessionMessages(latest.sessionId, {
    dir: "/path/to/project",
    limit: 20
  });

  for (const msg of messages) {
    console.log(`[${msg.type}] ${msg.uuid}`);
  }
}
```